Claude Models on Google Cloud (Anthropic managed) and Claude Platform on AWS both let your own organization on the platform create user profiles, whose IDs attribute requests to end customers. In that arrangement there is nothing to link before you begin. The rule has a boundary: it applies only when the user profiles were created in that same organization. It doesn't cover user profiles that a different organization created.